Aisha, a bootcamp student, has her first tool server running on her laptop on port 3000. Before connecting it to anything else, she wants to click around and see whether the tools respond.

The MCP Inspector is made for this. As the `build-mcp-server` skill in Anthropic's mcp-server-dev plugin describes it, the Inspector connects to any MCP transport and lets a developer try tools interactively. It launches with one command:

```bash
npx @modelcontextprotocol/inspector
```

That opens a UI on localhost:6274. Because Aisha's server is a remote-HTTP style server running locally, she selects "Streamable HTTP", pastes `http://localhost:3000/mcp`, and clicks Connect. The two ports play different roles: 6274 is where the Inspector's interface appears, while 3000 with the `/mcp` path is where the skill's scaffold server listens by default.